Amazon Bedrock and Amazon Bedrock (bedrock-runtime) have identical listings for OpenTelemetry tracing in the Anthropic SDK: the Messages API is available with all models, and no other API appears. Moving between the two Bedrock variants therefore does not add Managed Agents. The AWS offering with a longer list is Claude Platform on AWS, where SDK tracing is available for Managed Agents as well as the Messages API, again with all models.